# Headless Meeting Bots with the Zoom Meeting SDK for Linux

The GitHub repository anthropics/knowledge-work-plugins includes a partner-built Zoom plugin, a Claude plugin for planning, building and debugging Zoom integrations. One of its skills, `meeting-sdk/linux`, deals with building headless meeting bots on the Zoom Meeting SDK for Linux. A headless program is one that runs without a graphical interface. The skill's guidance spans four areas: participating in meetings from a server, capturing raw media, transcription, and AI-powered meeting automation.

The skill describes the SDK as a C++ library optimized for headless server environments. Because it requires no GUI, it suits Docker containers and cloud deployments, and pre-configured Dockerfiles are provided for CentOS and Ubuntu.

Raw data access is what lets a bot work with the meeting's media itself. The SDK exposes video in the YUV420 format and audio as PCM at 32kHz. A bot that holds these streams can record them or pass them to an AI pipeline.

Two further components support operation on a server. The first is a GLib event loop, which the SDK uses for asynchronous handling of callbacks, the functions that run when an event occurs. The second is integration with PulseAudio, which supplies virtual audio devices for headless environments. PulseAudio also appears in the skill's troubleshooting links: audio problems under Docker are directed to the PulseAudio setup part of `references/linux-reference.md`, the file that also covers dependencies, Docker and CMake.